**Browser sign-in to Google works, then main.log says `client_secret is missing`. I assumed Desktop-app OAuth clients don't need a secret?**

Google's token endpoint requires the secret even for a **Desktop app** client. In Claude Desktop on third-party inference, this message means the Google MCP server's entry has no **Client secret**. Enter the secret of the client named in **Client ID**, and set **Authorization server** to `["https://accounts.google.com"]`. With MDM or a bootstrap server, the complete `managedMcpServers` entry for BigQuery looks like this:

```json
{
  "name": "BigQuery",
  "transport": "http",
  "url": "https://bigquery.googleapis.com/mcp",
  "oauth": {
    "clientId": "CLIENT_ID.apps.googleusercontent.com",
    "clientSecret": "GOCSPX-YOUR_CLIENT_SECRET",
    "authorizationServer": ["https://accounts.google.com"]
  }
}
```

In the Enterprise Admin Console, the same fields are on the **Connectors** page under **Desktop 3P**.